Turning raw request bytes into a verified event takes a single call in the Python SDK when you handle Claude Managed Agents (beta) webhooks. With `raw` as the body bytes and `headers` as a dictionary of request headers, that call both checks the signature and parses the payload:

```python
event = client.beta.webhooks.unwrap(raw.decode(), headers=headers)
```

Wrap it in a `try` block and return 401 on `standardwebhooks.WebhookVerificationError`. To import that exception, install the SDK with the `anthropic[webhooks]` extra, which brings in `standardwebhooks`.